Analyzing a pharmaceutical competitive landscape by company portfolios is one task Claude can take on with a connector from its marketplace. Producing interactive charts that show pipeline distributions and trial landscapes is another. Both capabilities appear in the listing for AdisInsight, the connector that gives Claude access to a drug and clinical trial intelligence database powered by Springer Nature.